**Q: I've been staring at a vague signature rejection from Claude Platform on AWS for an hour. My keys are fine. I'm signing with curl's `--aws-sigv4`. What am I missing?**

Look at the value of that option, which has the shape `aws:amz:<region>:<service>`. Two parts can go wrong. The SigV4 service name for Claude Platform on AWS is `aws-external-anthropic`, and the region has to equal the one in your endpoint URL. For the hostname `aws-external-anthropic.us-west-2.api.aws`, the matching value is:

```text
aws:amz:us-west-2:aws-external-anthropic
```

A wrong service name or a mismatched region produces only a generic signature-rejection error. You get no diagnostic that names the faulty part, so compare both parts against the URL yourself.